**Q: When somebody creates an OAuth app, can the Claude Compliance API tell me where users get sent after authorizing it, and which workspace it's tied to?**

Both details appear as optional fields on the `platform_oauth_app_created` activity returned by `GET /v1/compliance/activities`.

`redirect_uris` is an array of strings listing the URIs that users may be sent back to after they authorize the app. For an app that uses Apple App Attest, the array is empty.

`workspace_id` is the tagged ID of the workspace the app is scoped to. Not every app has a workspace scope: the field is null or absent if the app is not scoped to a workspace.